**Claude Desktop on 3P troubleshooting guides: the six symptoms**

The troubleshooting guides for Claude Desktop on third-party (3P), which is Claude Desktop configured for third-party inference mode, are organized by symptom. They cover six installation or setup problems:

1. The app shows the claude.ai sign-in screen.
2. The app shows a configuration error.
3. The workspace or Claude CLI fails to download.
4. Windows security policy blocks the workspace.
5. Claude keeps crashing after a new version is installed.
6. Endpoint security software blocks chats, tasks, and Code sessions.

An administrator finds the matching symptom and follows its guide.